**Which file to open in anthropics/financial-services**

The GitHub repository anthropics/financial-services ships each named agent in two forms from one source, a Claude Cowork plugin and a Claude Managed Agent template. This guide matches common tasks to the file that handles them.

**To see or change which plugins are registered,** open `marketplace.json`. It is the marketplace manifest and lists all plugins with their source paths.

**To change one plugin's name, description, version or component discovery settings,** open its `plugin.json`.

**To look up an MCP category,** open `mcp-categories.json`, which has the canonical definitions shared across plugins.

**To store settings that belong to one user,** use a `*.local.md` file. These files are gitignored.

**To define something invoked by name,** write a `commands/*.md` file. It becomes a slash command called as `/plugin:command-name`.

**To capture detailed knowledge or a workflow for a specific task,** use `skills/*/SKILL.md`. Skills are invoked automatically when their trigger conditions match.

**To work on the Managed Agent form of an agent,** go to `managed-agent-cookbooks/`, where every named agent has its own directory. Four items are there:

- `agent.yaml` refers its system prompt and skills to `../../plugins/agent-plugins/<slug>/...`, where `<slug>` is the agent's directory name.
- `subagents/*.yaml` describes the depth-1 leaf workers.
- `steering-examples.json` sits in the same directory.
- `README.md` records the security tier and handoff notes.